Diego, a release engineer, has an older and a newer Claude Code installed on the same machine. He worries that running the older one will hide or break background sessions that the newer one started.

Agent view, the research preview opened with `claude agents`, gained protection against this in two steps. From Claude Code v2.1.195, an older version no longer dropped newer sessions' `state.json` fields or hid those sessions from `claude agents`. Then v2.1.200 extended the guarantee to the session list in `roster.json`: an older version that rewrote the list preserved the fields written by a newer version. As a result, sessions started by the newer version kept accepting input after a restart of the supervisor, the process that manages background sessions.